**Q: If lead-finder, the skill in Anthropic's Small Business plugin, turns up no recent activity at a company, that lead is disqualified, right?**

That isn't how it works. "Nothing found" scores 2 out of 10 on signal, the component covering evidence that something is happening at a company right now. The skill's scoring guide describes that result as "Not disqualifying, just cold."

Two other weak signals rank above it. Seasonal timing that matches the company's buying cycle scores 6, because the time is right even though there is no specific trigger. A recent website or brand refresh scores 5, since the company is investing but the refresh is weak evidence of need.